The sequence diagram for a new meeting-notes bot has one arrow to Claude Platform: when a call ends, start a run and describe the note-taker in that same request. Nothing in the plan saves the note-taker beforehand.

Claude Managed Agents (beta) needs an earlier step. A session requires an agent that already exists, so every flow opens with CreateAgent, which saves an agent configuration, and calls CreateSession afterwards:

```
POST /v1/agents     # 1. CreateAgent
POST /v1/sessions   # 2. CreateSession
```

The corrected diagram saves the note-taker first, keeps its ID, and creates a session for each finished call. On session create, the `agent` field can be a bare ID string such as `agent="agent_abc123"`, which uses the agent's latest version. The Python and TypeScript methods are `client.beta.agents.create` and `client.beta.sessions.create`, and the SDK sets the `managed-agents-2026-04-01` beta header for both.